# Lab exercise: take apart a few-shot prompt for the Messages API (Python)

**Background.** Text Completions accepted one string in which `HUMAN_PROMPT` and `AI_PROMPT` marked who was speaking. The `anthropic` Python SDK 1.x removes that API, and `client.messages.create()` takes a list of turns instead. In the simplest case, `prompt=f"{HUMAN_PROMPT} Why is the sky blue?{AI_PROMPT}"` turns into `messages=[{"role": "user", "content": "Why is the sky blue?"}]`, and `from anthropic import AI_PROMPT, HUMAN_PROMPT` is deleted.

**Exercise.** Port these 0.x arguments, then say which `stop_reason` values the calling code should handle.

```python
max_tokens_to_sample=64,
stop_sequences=["###"],
prompt=(
    "Name the continent of each city."
    f"{HUMAN_PROMPT} Lima{AI_PROMPT} South America"
    f"{HUMAN_PROMPT} Nairobi{AI_PROMPT}"
),
```

**Solution.**

```python
message = client.messages.create(
    model="claude-opus-5-6",
    max_tokens=64,
    stop_sequences=["###"],
    system="Name the continent of each city.",
    messages=[
        {"role": "user", "content": "Lima"},
        {"role": "assistant", "content": "South America"},
        {"role": "user", "content": "Nairobi"},
    ],
)
```

**Marking notes.**

1. The sentence standing ahead of the first `HUMAN_PROMPT` is an instruction, so it belongs in `system=` and not in the list.
2. Every `HUMAN_PROMPT` turn gets the role `user`, and the answered `AI_PROMPT` turn gets `assistant`, in the original alternating order. As in the single-turn case, the empty `AI_PROMPT` at the end produces no message.
3. `max_tokens_to_sample=64` is renamed to `max_tokens=64`, while `stop_sequences=` is copied over as is.
4. The field `stop_reason` reports why generation ended. Existing comparisons with `"stop_sequence"` and `"max_tokens"` remain valid. A full answer adds `"end_turn"`, the new value that signals a normal completion.